If a connected system returns nothing, the forecast names it as unavailable and no figure is made up to fill the gap. An owner working from a CSV file still has a fully supported route to the same forecast. A risk flag identifies the customer, the amount and the days overdue, while the confidence bands rest on how much each customer's payments have varied historically. These rules are listed under "What doesn't change" for Anthropic's cash-flow-snapshot skill, in the small-business plugin, and they hold with the extra ledger, Shopify and Ramp inputs.